"AZD6738" and "ceralasertib" look unrelated as strings, yet both resolve to one drug. That pair is the example chosen to show how untidy names, aliases and internal codes can be matched to canonical entities, the standard records that stand behind variant labels. The capability belongs to the Maven Bio connector for Claude, according to its Claude marketplace listing.